**Glossary: five key-related values in the transparency log API**

Several similar-looking values come back from `GET /v1/compliance/transparency_log/keys`, the Compliance API endpoint that returns the keys for verifying checkpoints (signed statements of log size and root hash) of the beta Access Transparency transparency log. The request needs the `x-api-key` and `anthropic-version` headers. The JSON response has `type`, always `transparency_log_keys`, along with `origin` and the `log_keys` array.

**`origin`.** The origin line that this log's checkpoints carry. The field is informational. A verifier builds `axt.anthropic.com/<organization UUID>` itself and compares checkpoints with that string.

**`public_key`.** The key as base64 of its DER `SubjectPublicKeyInfo`. The neighboring `algorithm` field gives its type, such as `ecdsa_p256_sha256` or `ml_dsa_65`, and a verifier skips any key whose algorithm it does not support.

**`fingerprint`.** The SHA-256 of that DER structure, written as 64 lowercase hex digits.

**`key_hash`.** The first 4 bytes of `fingerprint`, written as eight lowercase hex digits. It is a selector that pairs a key with a signature line and is not an identity. It follows the ECDSA note-verifier rule and covers key bytes alone. The base signed-note format defines a name-dependent key ID for Ed25519 keys, but `key_hash` is not that ID and stays the same whatever the origin.

**`verifier_key`.** The key as a C2SP note-verifier string, `<origin>+<key_hash>+<base64 key>`. Its base64 part is a type identifier followed by the DER-encoded public key. The identifier is the byte `0x02` for `ecdsa_p256_sha256`, and tlog-tiles tooling that supports ECDSA note keys, such as the Go module `github.com/transparency-dev/formats`, accepts that string. For `ml_dsa_65`, the identifier is the byte `0xff` followed by the text `axt.anthropic.com/ml-dsa-65`.